# Troubleshooting: a turn failed in the TypeScript Agent SDK

Start with the optional `error` field on the assistant message (`SDKAssistantMessage`). Its type, `SDKAssistantMessageError`, has twelve values: `'authentication_failed'`, `'oauth_org_not_allowed'`, `'account_on_hold'`, `'billing_error'`, `'rate_limit'`, `'overloaded'`, `'invalid_request'`, `'model_not_found'`, `'server_error'`, `'max_output_tokens'`, `'cloud_credential_error'` and `'unknown'`.

**Symptom: `'model_not_found'`, although the model name is spelled correctly.**
The value has two causes. Either the selected model doesn't exist, or it isn't available to your account or deployment.

**Symptom: an HTTP 529 ended the turn, and the handler for `'overloaded'` never ran.**
The `'overloaded'` value shows up on `api_retry` events when the API returns a 529 because the server is at capacity. When a 529 ends the turn, the assistant message carries `'server_error'`. A 429 against your quota is a separate case and is reported as `'rate_limit'`.

**Symptom: `'cloud_credential_error'`.**
Claude Code could not get usable AWS, Google Cloud or Azure credentials on the machine where it runs, so look at the credentials on that machine. The value needs TypeScript Agent SDK v0.3.267 or later, the release that bundles Claude Code v2.1.267. For Azure it needs Claude Code v2.1.317 or later.

**Symptom: the model refused, and you need to know whether a retry ran.**
Look for one of two `type: "system"` messages and read its `subtype`:

* `"model_refusal_fallback"` (`SDKModelRefusalFallbackMessage`, Agent SDK v0.3.170 or later) means the stream ended with a refusal and the turn is retried on a fallback model. It names both models in `original_model` and `fallback_model`.
* `"model_refusal_no_fallback"` (`SDKModelRefusalNoFallbackMessage`, Agent SDK v0.3.193 or later) means the stream ended with a refusal and no retry runs. Having no fallback model configured is one reason. It carries `original_model`.